`.env`, `compose.config.yaml`, and the Compose files of the new release are the places to edit when self-hosted Claude Managed Agents is upgraded from 0.15.0 or earlier on Docker Compose with your own Compose files or mounts. The new release keeps Compose files one level down in `compose` and uses different container paths. Without these changes, the server can't find your files:

| Item | From | To |
| --- | --- | --- |
| Relative paths | `./bin` (example) | `../bin` |
| Server service | `cma-onprem` | `cma-server` |
| Container paths, `/etc` | `/etc/cma-onprem/` | `/etc/cma-server/` |
| Container paths, `/run` | `/run/cma-onprem/` | `/run/cma-server/` |